**What's the right order of operations for getting a scheduled deployment off a model that's retiring, or off a subagent we archived?**

Claude Managed Agents (beta) uses the same three steps for both cases, and for models that are already retired:

1. Change the agent first. Remove or replace the archived subagent, or make the agent changes that move it off the retiring or retired model.
2. Update the deployment and send the same agent ID again in `agent` (`Agent` in C# and Go). A deployment keeps the agent version it has, so this is what moves it to the latest one.
3. Unpause the deployment if it's paused.

The last step in the Python SDK:

```python
client.beta.deployments.unpause(deployment.id)
```

The schedule then resumes from its next occurrence.